The Sign in with Claude flow (beta, on Claude Platform) consists of five steps that an app's back end performs each time a user clicks the sign-in button:

1. Redirect the browser to Claude with a PKCE (Proof Key for Code Exchange) code challenge.
2. Check the `state` and `iss` values on the callback.
3. Send the returned code and the code verifier to `auth.claude.com` to get the ID token.
4. Validate the ID token.
5. Create or link the user's account.

Between steps 1 and 2, the user signs in to Claude and approves the app.